**Removing a Claude project without opening it**

To get rid of a classic Claude project straight from your list of projects, find it in the list and click the "..." button in its upper right corner. Choose "Delete" in the menu, then confirm with "Yes, delete" when the pop-up appears. All of this takes place on the "Projects" page. You can't restore the project or its chats, files, and instructions afterward, and archived projects don't offer deletion until they are unarchived.